A technology reporter is writing about why corporate defenders feel outpaced, and she wants a practitioner's account of what has changed between the people who break in and the people who keep them out.

Geng Sng, CTO of the cybersecurity startup Cogent, gave one in the Cogent case study on claude.com. "AI has shifted the balance of power in cybersecurity," he said. "Attackers now automate most of the attack lifecycle, compressing what once took weeks into hours. Meanwhile, defenders still rely on fragmented tools and manual coordination." His argument is about an imbalance in speed: one side has automated, and the other still moves information between separate tools and people by hand. The case study says Cogent's founders wanted a system that does the defenders' work continuously and at machine speed across the full vulnerability lifecycle.